The Claude Code CLI Dev Container Feature, whose id is `claude-code`, installs the Claude Code CLI globally in a dev container. It is one of the Dev Container Features kept in the GitHub repository anthropics/devcontainer-features, and its files sit in the `src/claude-code` directory. The feature's README gives it the title "Claude Code CLI (claude-code)" and describes its job in a single line: "Installs the Claude Code CLI globally".